**Keeping different effort levels for different models in Claude Code**

Someone who moves between models and prefers a different default effort level on each one got that behavior in Claude Code 2.1.251, released August 28, 2026. Each model retained its own setting across switches, so returning to a model brought back the level saved for it. The command that saved these per-model defaults was `/effort`.